An auction house finished a vendor assessment of Claude Platform last quarter, and a developer now argues that a colleague's catalog-writing folder is covered by that approval. The folder is an Agent Skill: a directory holding `SKILL.md` plus any referenced files and scripts. The argument merges two questions that an enterprise has to answer separately.

Whether Skills are safe in general is a platform-level security matter. Whether this particular Skill is safe depends on vetting it. Before deployment, the team evaluates it against risk indicators: code execution, instruction manipulation, MCP server references, network access patterns and hardcoded credentials rate High concern, while filesystem access scope and tool calls rate Medium. The team then completes the eight-step review checklist. Being written in-house earns no exemption, because the checklist applies to Skills from internal contributors just as it does to those from third parties.